**What `tool_use_id` must hold in your reply**

`tool_use_id` in a `tool_result` tells the Claude API which call you are answering. With programmatic tool calling, where Claude's code calls your tools under code execution version `code_execution_20260120` or later, the value is the `id` of the programmatic `tool_use` block, such as `toolu_def456`. The `srvtoolu_...` ID belongs to the code execution block and is the wrong value here.

```python
# Python SDK
{
    "type": "tool_result",
    "tool_use_id": "toolu_def456",
    "content": '[{"customer_id": "C1", "revenue": 45000}, {"customer_id": "C2", "revenue": 38000}, ...]',
}
```